**An old key lingering in the shell profile**

Years ago, a freelancer added an `export ANTHROPIC_API_KEY` line to her shell profile and forgot about it. Today she is trying self-hosted Claude Managed Agents with Docker Compose for a wedding-invitation drafting agent. The readiness check answers `not_ready`, with the `upstream` check in the state `failed`.

That result means the Claude API rejected the Claude API key that the server sent. The usual fix is to correct `ANTHROPIC_API_KEY` in `.env` and start the stack again. Her case has an extra step: when the shell also sets `ANTHROPIC_API_KEY`, Compose takes the shell's value over the one in `.env`. In the terminal she uses for `docker compose`, she clears the variable first:

```bash
unset ANTHROPIC_API_KEY
docker compose up -d
```

With the shell's value gone, the server gets the key from `.env`.